**Anthropic PHP SDK 1.2.0**

Version 1.2.0 of the Anthropic PHP SDK (`anthropics/anthropic-sdk-php`) came out on 2026-10-23 with two API features. The first was support for message threads. The second was usage and cost reports by dimension, and with their arrival the older usage and cost reports were marked as legacy.